**Why a new scheduled task may come with a GitHub setup note**

Cloning a repository requires GitHub access, so a Claude Code cloud scheduled task that uses one depends on your account having it. Two methods exist for granting that access, and members of Team or Enterprise organizations can use a method only after a Claude organization Owner enables it. A setup note explaining how to grant access appears when Claude finds that your account lacks access to the repository you were working in. That check happens when you create the task in the CLI with `/schedule`. The feature, once called routines, is in research preview.